An `<avoid_excessive_markdown_and_bullet_points>` block is a detailed prompt passage that gives current Claude models explicit formatting guidance for long-form content. It requests flowing prose in complete paragraphs, keeps Markdown primarily for inline code, code blocks and simple headings (## and ###), and tells Claude to avoid bold and italics. Its rule on lists reads:

```text
DO NOT use ordered lists (1. ...) or unordered lists (*) unless: a) you're presenting
truly discrete items where a list format is the best option, or b) the user explicitly
requests a list or ranking
```

Depending on the model, this strictness can suppress needed structure.